**I was about to spin up a fake HTTP server so my CI can check what my Rust code sends to Claude. Is there something lighter?**

The Anthropic Rust SDK (in beta) includes a mock client behind the `test-util` Cargo feature (`cargo add anthropic --features test-util`). `MockHttpClient`, in `anthropic::transport::mock`, lets you queue canned replies with `push_message()`, make calls through `api.client()`, and then inspect the requests it recorded with `last_request()`:

```rust
let api = MockHttpClient::new();
api.push_message(Message::mock("Hi!"));

let params = MessageCreateParams::builder()
    .model(Model::ClaudeOpus5_6)
    .max_tokens(1024)
    .messages([MessageParam::user("Hello, Claude")])
    .build();
let message = api.client().messages().create(params).await?;

assert_eq!(message.text(), "Hi!");
assert_eq!(api.last_request().json()["max_tokens"], 1024);
```

The last assertion checks the JSON body your code sent.